**Timeline: selected changes in Claude Code 2.1.94, 2.1.97 and 2.1.98**

**Version 2.1.94**

Plugin skill naming changed. A skill declared through `"skills": ["./"]` began taking its invocation name from the `name` field in its frontmatter, replacing the directory basename. The stated result is a name that stays stable across install methods.

**Version 2.1.97**

A focus view was added to `NO_FLICKER` mode, toggled with `Ctrl+O`. It displays three things: the prompt, a one-line tool summary with edit diffstats, and the final response.

Cedar policy files, identified by the extensions `.cedar` and `.cedarpolicy`, received syntax highlighting.

The `/agents` command started showing `● N running` next to agent types that have live subagent instances.

**Version 2.1.98**

Building on that indicator, `/agents` moved to a tabbed layout. Live subagents appear on a Running tab, and the Library tab offers two new actions, Run agent and View running instance.

The login screen gained a route into an interactive Google Vertex AI setup wizard, opened by selecting "3rd-party platform". Its guidance covers authenticating with GCP, configuring the project and region, verifying credentials, and pinning models.

Print mode received a new flag, `--exclude-dynamic-system-prompt-sections`, which was added to improve prompt caching across users.

Read in order, the `/agents` entries show one feature developing over two consecutive changelog entries, from a count of running subagents in 2.1.97 to a dedicated Running tab in 2.1.98.